Which policy governed a tool call whose event gives an outcome but names no policy? In Claude Managed Agents, events that predate the policy-naming field still carry the outcome in `evaluated_permission`, and that value supplies the answer. Treat `"allow"` on such an event as the `always_allow` policy, and treat `"ask"` as the `always_ask` policy. The field that these early events lack is the `evaluation` object, whose `type` identifies the policy on most tool-use events.